**Q: I assumed "Their Pitch" on the competitive-brief battlecard is where I write my own assessment of the competitor. Is that how it works?**

Not quite. In the battlecard format from the competitive-brief skill in Anthropic's marketing plugin, "Their Pitch" captures the competitor's own account of itself. It records three things: how the competitor describes itself, its primary tagline, and its top 3 claimed differentiators. The word "claimed" matters, since these are the points that the competitor asserts. The battlecard, a one-page reference for sales and marketing teams, has separate Strengths and Weaknesses sections for where the competitor genuinely competes well and where its offering falls short.